**Q: I rotated the environment key for our Claude Managed Agents Kubernetes sandboxes and restarted the dispatcher. Nothing uses the old key anymore, so I can revoke it right away, correct?**

Not yet. The dispatcher is the only component that reads the key, and after you update the `cma-environment` Secret and restart it, it uses the new one. Running sandboxes still depend on the old key indirectly: the session tokens already handed to them were issued under it. Where revoking a key also ends the tokens issued under it, those sessions lose their work in progress.

The safe sequence is to create the new key for the same environment in the Console, replace it in the Secret and restart the dispatcher, and revoke the old key only once the sessions that started under it have gone idle.